Android 13 or later is the version condition on Android, and on iPhone the latest version of the app is needed, for the balance-hiding setting in Claude's Personal Finance beta. The web and desktop are supported as well. Those are the platforms the Claude changelog named on December 18, 2026 for privacy mode, which conceals balances but leaves chats unhidden.